**Q: Our small nonprofit only uses Claude through regular chat. Does Anthropic's "Claude for Nonprofits: Moving Your Workflow Beyond Chat" webinar say that chat is a slow way to get results?**

No. The webinar says the reverse about speed: chat is the fastest way to get something useful out of Claude. Its concern is that chat is also where most nonprofit teams stop. Anthropic names three consequences of stopping there. Every conversation starts from zero. The output depends on whoever is writing the prompt. And the techniques that a team's best people figure out never reach the rest of the team. The session presents Projects, Skills and Connectors as the steps that come after chat.